A page previewed in Code, for instance from a local development server, may fail to load an outside script, font, image, frame, or data because Claude Desktop on third-party (3P) blocked the request. Where sessions run on the device, the app permits `localhost` and the hosts in `allowedEgressHosts`. From version 6.6395.0, it does so whether or not the built-in browser is on. No limit applies in the preview pane when the key is unset or includes `*`. The check misses some connections that page scripts open, so the firewall or proxy should enforce the restriction.